**New to this: how does the know-how in employees' heads get into Cox's go-to-market agent, and does the agent have to follow it?**

Accenture built Cox Communications a "Skill Studio" for this purpose. There, business users document their tacit knowledge, the judgment that used to live only in people's heads, as reusable skills that the go-to-market agent calls on when it needs them. One skill covers interpreting competitive data and formulating actions from it.

For the most part, the agent is not bound by them. Anthropic's June 29, 2026 case study says the majority of the skills are optional, so the agent may use them but is not required to. It can also modify skills over time as it optimizes its actions and learns from its results. The agent was in pilot at that date.